**How a client learns whether a custom tool may run**

A client that runs custom tools for a Managed Agents agent needs to know what was decided about each call. The server makes that decision call by call, by evaluating the policy that the Anthropic Terraform provider's `anthropic_beta_agent` resource sets in `tools.custom.permission_policy`. The client finds the result on the `agent.custom_tool_use` event for that call, under the name `evaluated_permission`.